A mobile developer asks Claude Code to look up a push notification limit on a vendor's site. She expected a plain page download, but the transcript shows Claude handing the job to another agent, and she wonders whether a plugin she never installed has crept in.

Nothing was installed. That helper is `web-fetch`, the subagent built into Claude Code for reading web pages on Claude's behalf. A subagent handles a task in its own context window, and Claude starts one with the Agent tool.

The sequence has three steps. Claude calls the Agent tool and passes `web-fetch` the URL together with a question about the page. The subagent calls the WebFetch tool and reads the page. It then sends Claude the answer. Sessions can use it when signed in with a claude.ai account on Claude Code v2.1.287 or later, unless the setup turns it off.